**Troubleshooting: a GitHub token changed while a Managed Agents session still uses the old one (Go)**

*Situation.* A Claude Managed Agents session was created with a GitHub repository mounted, and the token for that repository has since been replaced. The mount was declared in the `Resources` field of `client.Beta.Sessions.New`:

```go
Resources: []anthropic.BetaSessionNewParamsResourceUnion{
    {
        OfGitHubRepository: &anthropic.BetaManagedAgentsGitHubRepositoryResourceParams{
            URL:                "https://github.com/org/repo",
            MountPath:          anthropic.String("/workspace/repo"),
            AuthorizationToken: "ghp_your_github_token",
        },
    },
},
```

*Check which secret changed.* The mounted repository holds its `AuthorizationToken` on the resource itself. The GitHub MCP credential is stored elsewhere, in a vault attached through `VaultIDs`. A repository token is therefore rotated on the session resource.

*Fix.* Find the resource ID by listing the session's resources, then update that resource on the existing session:

```go
listed, err := client.Beta.Sessions.Resources.List(ctx, session.ID, anthropic.BetaSessionResourceListParams{})
if err != nil {
    panic(err)
}
repoResourceID := listed.Data[0].ID

_, err = client.Beta.Sessions.Resources.Update(ctx, repoResourceID, anthropic.BetaSessionResourceUpdateParams{
    SessionID:          session.ID,
    AuthorizationToken: "ghp_your_new_github_token",
})
if err != nil {
    panic(err)
}
```

*Watch the argument order.* `List` takes the session ID positionally. `Update` takes the resource ID in that position, and the session ID belongs in the `SessionID` field. The new token is a plain string.

*Watch the index.* Reading `Data[0]` suits a session whose only resource is this repository. A session can mount multiple repositories, one `OfGitHubRepository` entry apiece, for example at `/workspace/frontend` and `/workspace/backend`, and each has a separate `URL`, `MountPath` and `AuthorizationToken`. In that case, confirm which listed resource is the intended one before updating it.